**Archiving a service account from the shell**

To archive a Claude API service account from a terminal, set `SERVICE_ACCOUNT_ID` to the account's ID and put an `org:admin`-scoped OAuth access token, not an Admin API key, in the variable used for the `Authorization: Bearer` header. Then send an empty POST:

```bash
curl https://api.anthropic.com/v1/organizations/service_accounts/$SERVICE_ACCOUNT_ID/archive \
    -X POST \
    -H 'Content-Length: 0' \
    -H 'anthropic-version: 2026-10-21' \
    -H "Authorization: Bearer $ANTHROPIC_API_KEY"
```

This curl command invokes the beta endpoint called Archive Service Account.